After seeing `Marketplace team-tools is added but ignored` in Claude Code, a mobile developer removed the catalog, added it back, and then found that his plugins were still missing. He had stopped one step early.

That message means the entry for a marketplace, a catalog Claude Code installs plugins from, failed a check, so it and its plugins stopped loading. The message states a fix to follow, and the general repair has three steps. First, remove the marketplace in the shell:

```shell
claude plugin marketplace remove team-tools
```

Second, add it again from a supported source or a local path. Third, reinstall each plugin, because the remove command uninstalls them:

```shell
claude plugin install <plugin>@team-tools
```

One exception applies. If Claude Code refused the marketplace's name, adding it again under the same name is refused again.